**Release Agent client: what is left for you to write**

The Release Agent client is the Python program in the async tools tutorial for Claude Managed Agents (beta). It runs a `deploy` custom tool in the background while it messages the agent. Real use takes two changes. First, put your own code where this stand-in is:

```python
def run_deploy(tool_input: dict[str, object]) -> str:
    time.sleep(2)
    if "branch" not in tool_input:
        raise ValueError("branch is required")
    return "Deployed to staging."
```

Second, add handling for failures, such as an event stream that ends early.